TikTok for Business is a plugin listed in the Claude marketplace. Its one-line description reads "Create, manage, and analyze advertising campaigns on TikTok." Behind the plugin is the TikTok for Business MCP Server, where MCP stands for Model Context Protocol, and the listing says this server connects Claude directly to the TikTok Ads platform. The marketplace page offers an "Add to Claude" link and a list of the plugin's tools.